The content-strategy skill of Anthropic's Small Business plugin warns Claude not to ignore low-velocity, high-margin products, meaning items that sell in low volume but keep a large share of their revenue as profit. A service such as consulting might generate less total revenue than a cheap commodity product and still be far more profitable. According to the skill, obsessing over volume winners while ignoring margin leaders prioritizes busy-work over profit. It directs Claude to ask which product brings in the most profit per unit, applying each product's margin to its revenue instead of comparing revenue alone.